**`name` inside `configs`: the tool, not the server**

Within an `mcp_toolset` in Claude Managed Agents (beta), the `name` of a `configs` entry identifies a tool. It must be the bare tool name as the Model Context Protocol (MCP) server reports it.

```json
{
  "type": "mcp_toolset",
  "mcp_server_name": "github",
  "configs": [{ "name": "list_issues", "enabled": false }]
}
```

The server is identified separately, by `mcp_server_name`, so `list_issues` stands alone.